Changing the setup that Anthropic's Verification Portal gives you, or running it in some other cloud account, works against the check that follows, since verification looks for exactly what the portal showed. The portal displays that setup for a specific account once you've chosen the cloud, typed the account's ID, and clicked **Next**. The whole sequence opens at https://portal.anthropic.com/linked-accounts with **Link account**.